To keep settings simple, a greeting-card generator reuses one variable for both the model that writes the verse and the model that it consults for ideas. The trick worked on `claude-sonnet-4-6`, but the budget tier on `claude-haiku-4-5` fails with `400 invalid_request_error`.

In the Claude API advisor tool (beta), the writer is the executor (request `model`) and the consulted model is the advisor (tool `model`). `claude-haiku-4-5` is the one exception to self-pairing. It can be the executor, but it is not a valid advisor for any executor, itself included. Every other supported executor accepts its own model ID as the advisor.

The Python code needs a special case, here using `claude-sonnet-4-6`, which a `claude-haiku-4-5` executor accepts:

```python
advisor = "claude-sonnet-4-6" if model == "claude-haiku-4-5" else model
tools = [{"type": "advisor_20260301", "name": "advisor", "model": advisor}]
```